**A tool you can toggle in Claude Code without losing the cache**

Changing which tools are defined in a Claude Code request normally invalidates the prompt cache. Those definitions come first in the request, alongside the core instructions in the system prompt layer, and any difference there forces everything behind it to be recomputed. A definition that comes after the cache breakpoint doesn't touch the cached prefix when it appears or disappears. The advisor tool is positioned that way, so `/advisor` can be turned on or off and the prefix still reads from cache.